**Q: My usage dashboard runs a regex over Claude model IDs to bucket them as Opus, Sonnet and so on. Is there something sturdier?**

There is. Claude's Models API returns a `line` field for each model, naming the model line it belongs to, and you should read that instead of inferring the family from `id`. Claude Opus 4.5 and Claude Opus 4.6, for instance, both come back with `opus`. The same field suits other groupings, such as a model picker.

Plan for two cases when you switch over. A model that belongs to no line has `line` set to `null`, so it needs a fallback bucket. Anthropic might also add lines, so an unfamiliar value should create a new group and not break the dashboard.